**Q: If my agent resumes its previous session it remembers what it found, so there's nothing to check, correct?**

The memory is there when the resume works, but you should make each run prove that it did. With the Claude Agent SDK, have the agent echo the previous run's findings back in its reply; a broken resume then shows up in the log the moment it happens. The Claude Cookbook's scheduled repository reviewer (Python) does this with fields in its `output_format` schema replies. Every resumed run prints a `RESUME-LINK` line, and `RESUME-LINK-BROKEN` prints when the session was lost, the echo was lost, or recall hit zero.